Everything in the `anthropics/financial-services` repository (Claude for Financial Services) is, in its README's words, available "two ways from one source." One route is to install it as a Claude Cowork plugin. The other is to deploy it through the Claude Managed Agents API behind a firm's own workflow engine. The system prompt and the skills are identical on both routes, so the user's choice is about where it runs.